After adding a Claude job to the team's GitLab project, Noor typed `@claude` in an issue comment and waited. No pipeline started, and her product manager still has to ask a developer to launch the job by hand.

In Claude Code for GitLab CI/CD, currently in beta, mention-driven triggers are an optional step that Noor has to enable. The step has two parts. She adds a project webhook for "Comments (notes)" that points to her event listener, the service that receives those webhook events. She then has the listener call GitLab's pipeline trigger API whenever a comment contains `@claude`, passing variables like `AI_FLOW_INPUT` and `AI_FLOW_CONTEXT`.

The `rules` of the Claude job in `.gitlab-ci.yml` can be adjusted to fit web/API triggers of this kind.